When the reminder project in the Claude Academy course "Claude with Amazon Bedrock" creates a reminder, the result is printed text. In the example run, the notebook output showed the reminder "Go to the doctor appointment" for 2025-07-12T00:00:00. Nothing is passed to a real reminder system, because the supplied Python function does no more than print. A developer who wants integration with an actual reminder system would extend that function, the tool named `set_reminder`.